**How do I turn Research off in Claude?**

Click the blue indicator at the bottom of the chat window. That indicator shows up when you enable Research, the multi-search feature for paid Claude plans (Pro, Max, Team, or Enterprise) on the web, Claude Desktop, and Claude Mobile, and clicking it disables the feature. To bring Research back later, click the "+" button on the bottom left of the chat interface and select "Research," and the blue indicator will reappear. Usage is one reason to switch it off when you don't need it, because research sessions can use up your limits faster.